Voice recording sharing, the opt-in that lets Anthropic keep audio from Claude voice mode conversations and dictated prompts, currently works only on Claude for iOS and Android. Its setting doesn't appear on the web or in Claude Desktop. Anthropic doesn't keep recordings from voice mode or dictation on either of those two surfaces. On mobile, the option is offered on Free, Pro, Max, and Ultra plans.